An interface that can change with no deprecation period, and that must be switched on with a beta header on each request, is what developers get when they work with tunnels in the Claude API. The required value is `mcp-tunnels-2026-06-22`, sent in the `anthropic-beta` header. These conditions apply because the Tunnels API, which includes endpoints such as List Tunnel Certificates, is in research preview.

```bash
-H 'anthropic-beta: mcp-tunnels-2026-06-22'
```